**I answered a pending call on a session at its budget and got `budget_reached` afterward. Do other stops work the same way, with the real reason arriving later?**

No, the budget is the special case. In Claude Managed Agents (beta) with async tools, a thread idles with `requires_action` after a stop when a call waits on you. At the budget, your answer is followed by the script continuing or the server ending it, and `budget_reached` arrives once no script remains open. For any other stop, no later idle event carries the stop's own reason. The agent can continue after you answer or send a message, and if the thread belongs to a subagent, it doesn't terminate.